In Kwame's procurement tool, the lead agent sometimes tells a helper to check a different supplier, but the helper finishes its original job and the correction disappears.

The Claude Cookbook notebook "Multi-agent teams under latency pressure and budgets" (Python, Messages API, default `claude-fable-5-1`) closes that gap. When a helper's response has `stop_reason` equal to `end_turn`, the loop first drains the helper's inbox. Any messages that arrived while it worked become a new user message, and the helper keeps going:

```python
mail = hub.drain(name) if report_to and resp.stop_reason == "end_turn" else ""
if mail:
    messages.append({"role": "user", "content": mail.lstrip()})
    continue
```

The check applies only to agents with `report_to` set, which are the helpers, and only on a normal end of turn. Once a helper is really done, its final text is posted automatically to the lead's inbox under the heading "(final report)".